# Troubleshooting: no "Reset for free" button for a Claude limit reset

**Symptom:** You expected to use a limit reset, the occasional offer that restores usage on eligible Claude plans, but you can't find the "Reset for free" button.

**Check 1: Are you in Claude Code?** The button isn't currently available in Claude Code in the terminal or IDE. Open Claude in a browser, Claude Desktop or the mobile apps and use the reset there. This still helps your coding session, because usage limits are shared across your Claude account, and the usage that the reset restores applies in Claude Code as well.

**Check 2: Are you looking in the right place?** The button lives in the **Limit resets** section of Settings > Usage on the web, on Claude Desktop and on Claude Mobile. Click "Reset for free" there, then click "Reset for free" again to confirm. The same button also appears on the message that you see when you reach a limit.

**Check 3: Has the offer expired?** A reset that goes unused expires on the day and time listed on the offer. For a reset with an expiry, Settings > Usage (claude.ai/settings/usage) shows the date.

**Check 4: Did your plan change?** Downgrading or canceling your plan before using the reset removes it. After either change, the reset is no longer available.